**Returning the output of one tool call**

When the model has asked for just one tool call during Model Context Protocol (MCP) sampling, the server can send the output back without wrapping it in an outer array. A message with the "user" role is valid when its `content` is a lone object of type `tool_result`:

```json
{"role": "user", "content": {"type": "tool_result", "toolUseId": "call_123", "content": [{"type": "text", "text": "Result data"}]}}
```

Here `call_123` identifies the tool use being answered. Since MCP version 2026-07-28, sampling (LLM generation via the client) has been deprecated. It SHOULD NOT be used in new implementations, and older ones SHOULD integrate with LLM provider APIs directly.